**After an automatic raise ends, what limit does the member go back to?**

*One of our members had her own cap, then got an automatic bump. Can the API tell me the number she returns to?*

It can. In a row from the Claude API's beta List Effective Spend Limits endpoint (`GET /v1/organizations/spend_limits/effective`, Claude Enterprise organizations only), read `auto_raise.reverts_to`. When the member had a per-user limit before the raise, the object has this shape:

```json
{
  "amount": "50000",
  "type": "amount"
}
```

The `amount` is a string, and it is the earlier per-user amount that the revert restores. Branch on `type` before reading it: a member who had no per-user limit for that period gets `"type": "inherited"` instead, meaning the revert removes the limit and any inherited limit applies again.